**No partial deferral inside a toolset**

Deferring some enabled members of a toolset while loading the others up front is not a valid arrangement for computer use or browser use in the Claude API. All enabled members need a matching resolved value for `defer_loading`, the setting that holds tools out of context until tool search finds them. Discovery is equally whole: a search that finds the toolset brings in all its enabled members together. Tool search requires Claude 4.5 or later, and this unit behavior describes `browser_toolset_20260801` and `computer_toolset_20260801`.